# Worked example: what `/code-review` remembers between runs

Priya uses `/code-review` in interactive Claude Code sessions on v2.1.288 or later, the versions that support `--max-findings`. Her week shows which arguments carry over to later reviews.

**Monday.** She types `/code-review` and has never typed an effort level before, so the review uses the session's current effort.

**Tuesday.** Before a large merge she wants a wide search:

```text
/code-review high --max-findings 20
```

Effort levels from `medium` through `max` broaden the review's coverage. The `--max-findings 20` flag reports up to 20 findings in place of the usual limit. She could have typed `--max-findings all` to lift the limit, although a review that reports through the `ReportFindings` tool stops at 32.

**Wednesday.** In a new session she types `/code-review` alone. Claude Code shows `Reusing high effort, the level you typed last time`, because the last typed level from `low` through `max` carries over even from an earlier session. The limit of 20 is reused too.

**Thursday.** She runs `/code-review ultra`, the deeper cloud review. It neither uses nor updates the remembered level, so `high` stays in place. A non-interactive `claude -p` review that she runs later with its own level and `--max-findings` value leaves both remembered settings unchanged.

**Friday.** For a small patch she wants fewer false positives and the normal cap:

```text
/code-review low --max-findings default
```

At `low`, the review reports the findings it is most confident in. Typing `low` makes it the level that later runs reuse, and `--max-findings default` ends the reuse of 20.